**Q: My EFS flow is: match against Anthropic's list, run our own approved criteria on the hits, then send customers off to finish up with Anthropic. Review?**

Two corrections and one addition. If you have criteria that Anthropic approved in writing, they run before the Enterprise Frontier Safeguards (EFS) eligibility list, so swap your first two steps.

Next, drop the hand-off. A customer who has a direct agreement with you and is on the list has nothing to complete with Anthropic. They're eligible, and you can mark their user profile.

Your flow also lacks a branch for misses. When a customer with a direct agreement isn't on the list, ask your account team, and treat that customer as one without EFS until Anthropic approves them.